The returns-analysis skill in Anthropic's anthropics/financial-services repository defines its two main private equity return measures, MOIC (multiple on invested capital) and IRR (internal rate of return), with these formulas:

```
MOIC = Exit Equity Value / Equity Invested
IRR = solve for r: Equity Invested × (1 + r)^n = Exit Equity Value (adjust for interim cash flows)
```

MOIC is a simple ratio. IRR is the rate r that satisfies the equation, with an adjustment whenever interim cash flows occur.